**Reference card: adaptive thinking on Claude Platform**

**Definition.** For each request, Claude works out whether to think and how long to spend. There is no token budget for the developer to set. Hard requests receive the reasoning that they need, and routine requests stay fast.

**Controls.** Developers steer it in two ways: with effort, the setting for how often and how deeply Claude thinks, and with the prompt.

**Good fit.** One case is traffic that mixes hard and routine requests, such as a help desk that receives both quick lookups and tangled bug reports. Another is agent work in which one step needs reasoning and the next does not.

**Status.** The feature is stable.

**Models, by generation.**

| Generation | Model IDs |
| --- | --- |
| 5.6 | `claude-opus-5-6`, `claude-sonnet-5-6` |
| 5.5 | `claude-opus-5-5`, `claude-sonnet-5-5`, `claude-haiku-5-5` |
| 5.2 | `claude-fable-5-2`, `claude-mythos-5-2` |
| 5.1 | `claude-fable-5-1`, `claude-mythos-5-1` |
| 5 | `claude-fable-5`, `claude-mythos-5`, `claude-opus-5`, `claude-sonnet-5` |
| 4.x | `claude-opus-4-8`, `claude-opus-4-7`, `claude-opus-4-6`, `claude-sonnet-4-6` |
| Preview | `claude-mythos-preview` |

**Platforms.** Adaptive thinking is stable on each of these:

- Claude API
- Amazon Bedrock, and Amazon Bedrock (`bedrock-runtime`)
- Claude Platform on AWS
- Claude Models on Google Cloud (Anthropic managed)
- Claude Models on Google Cloud (Google managed)
- Microsoft Foundry

**Data retention.** The feature is eligible for zero data retention (ZDR). Restrictions apply to Covered Models.